Nadia runs operations for a small logistics company and has built an assistant with the Claude Agent SDK for Python. She wants it to reach the shipment database, a carrier's API and the team's code repositories. Her plan so far is to write separate glue code for each system, and the list keeps growing.

MCP (Model Context Protocol) fits this job. It is an open-source standard for AI-tool integrations that makes it easy to connect an agent to external systems such as databases, APIs, file systems and other specialized services. Each system is reached through an MCP server, which gives the agent a set of tools.

In the Claude Agent SDK, Nadia describes each server in a dictionary and passes it to the `mcp_servers` parameter of `ClaudeAgentOptions`. The Git MCP server and the official GitHub MCP server are two such servers, covering local repositories and the GitHub platform.